**Briefing: what the invention-intake skill leaves to patent practitioners**

*Subject.* The `/ip-legal:invention-intake` skill in the ip-legal plugin of Anthropic's claude-for-legal repository screens invention disclosures. Its guardrails reserve several judgments for people.

*The filing decision.* The screen is a triage step. The attorney or agent responsible for patent prosecution decides what to file, and the screen feeds that person without replacing them.

*The patentability conclusion.* Claude is told never to describe an invention as "patentable." A registered practitioner reaches that conclusion after a prior-art search and claim construction, neither of which the screen supplies. The furthest the memo may go is "passes the initial screen, warrants further investigation."

*The prior-art search.* The skill forbids doing one within the screen. A WebSearch for "does this already exist" counts as a credibility check that the user could also run. Sanity-checking novelty on the web is allowed, provided Claude says explicitly that the result is context for the screen and not a prior-art search, and tags it:

```
[web — verify]
```

*Close § 101 questions.* Section 101 is the US standard for subject-matter eligibility, which asks whether an invention is an abstract idea, law of nature or natural phenomenon. Anything borderline under Alice/Mayo, the analysis applied to that question, is to be flagged for specialist review instead of decided. The skill gives two reasons: practitioners routinely disagree about § 101, and a non-specialist's confident call ages badly.

*Consequence for reviewers.* A favorable memo from this skill signals that a search and attorney review are warranted. The search, the claim construction, any close eligibility call and the decision to file remain to be done after the memo arrives.